**Q: For Contextual Embeddings, do I just send Claude each chunk and ask for a summary?**

The chunk alone is not enough. Contextual Embeddings, as built in the Claude Cookbook contextual retrieval guide (September 13, 2024), add a short description to each chunk before it is embedded, and writing that description requires the surrounding document. For its codebase dataset, the guide does this for every chunk:

1. Pass Claude both the chunk and the full source file it was cut from.
2. Have Claude write a concise explanation of what the chunk contains and where it fits in the overall file.
3. Prepend that context to the chunk.
4. Embed the combined text.

The generated text does not replace the chunk. It is placed in front of the chunk, and both go to the embedding model together.